Between two runs of a Claude Enterprise chat export, people start new chats, add messages to old ones, move chats into or out of projects and delete chats in claude.ai. The Compliance API can report all of these changes for every user without a list of users being compiled. The second run resumes from a cursor kept by the first: the final page's `last_id`, submitted as `after_id`. This is the recommended approach, and it depends on an organization-wide List chats query (`user_ids[]` omitted) sorted with `order_by=updated_at`.